Unintended behavior and malicious behavior are different problems. A skill may do something its user never meant it to do even though nobody designed it to abuse its access. That non-malicious case goes undetected by skill and plugin scanning, the check available on Enterprise plans in Claude, Claude Cowork, and Enterprise plugin marketplaces, which looks only for third-party skills and plugins made to misuse access.